**Q: Don't I need to spell out every single step for Claude Tag, or it'll go off track?**

No. Lead with the goal: tell Claude Tag what you are trying to accomplish and why, describe what a good result looks like, and say where that result will go. After that, add the steps or constraints that you actually care about and leave the others out. When Claude knows your intent, it can make good calls on the details you never mentioned.

For example: "Summarize this month's customer feedback so we can choose priorities at the planning meeting. A good result is a one-page list of themes that I can paste into the agenda. Group the themes by product area."